**The parsing step of the example URL policy**

The example URL policy for Claude's browser toolset (beta) rewrites each `\` as `/` and then parses, because that is how a browser reads a web URL. In Python the parser is `urlsplit`, and a `ValueError` makes the check return `False`. `with_scheme` is the URL after any missing scheme was added.

```python
try:
    parts = urlsplit(with_scheme.replace("\\", "/"))
except ValueError:
    return False
```

The TypeScript version relies on `URL.parse`. Neither version is production grade: a real policy must parse as the browser does and must not find the hostname by splitting a string.